**Advice that ignores a plan the agent had already made**

A wedding-seating planner built on Claude has a fast model arrange guests and consult a stronger one through the advisor tool (beta, header `advisor-tool-2026-03-01`). The developer notices that the guidance never mentions the table-by-table strategy that the fast model had worked out. That strategy existed only in its thinking blocks.

The advisor, the higher-intelligence model, is given the transcript of the executor, the faster model, as quoted context. This transcript holds the application's system prompt, the tool definitions, earlier turns and tool results, and whatever text the executor has written so far in the current turn. Thinking blocks are not something to count on, and a plan living only there might never reach the advisor. A seating strategy written in the executor's visible text before the call is part of what the advisor reads.